**How to pick the Claude Platform documentation to feed a language model**

This procedure applies when the reader of the Claude Platform documentation is a model. Claude Platform covers the Claude API, its SDKs and its tools. "AI ingestion" means supplying text for a model to take in, and Anthropic offers two resources for it.

1. **Start at the page that lists both.** The "Additional resources" page, at https://platform.claude.com/docs/en/about-claude/additional-resources, gathers learning resources together with documentation formats optimized for AI ingestion. The heading to look for is "Resources for AI ingestion".

2. **Decide whether you need a guide or an index.** The two entries under that heading are different kinds of document. One is a short guide to the API. The other is an index of the documentation.

3. **For a guide, use the "API primer for Claude ingestion".** It is a concise API guide, and Claude is its intended reader. Its address is:

   ```
   https://platform.claude.com/docs/en/claude_api_primer
   ```

4. **For an index, use llms.txt.** It indexes the documentation in a form optimized for large language models (LLMs), and it is served at:

   ```
   https://platform.claude.com/llms.txt
   ```

5. **Check the address before saving it.** The primer's path begins with `/docs/en/` and separates its words with underscores. The path of llms.txt comes directly after the host name, with no `/docs/en/` segment.

As an example, a developer who wants Claude to have a compact account of the Claude API before a coding session stops at step 3. A developer whose tool needs an LLM-optimized index of the documentation goes to step 4.